One agent, many customers: a project-tracking product wants each customer's conversations to use that customer's own GitHub token. The developer's first plan is to create a separate agent per customer with the token stored inside it.

Claude Managed Agents (beta) splits these concerns. The agent declares the MCP server, the external server that supplies tools, with no authentication. Credentials go in a vault, and the session attaches the vault or vaults that hold credentials for those MCP server URLs. In the Claude PHP SDK:

```php
use Anthropic\Beta\Agents\BetaManagedAgentsURLMCPServerParams;

// In the agent's mcpServers: name and URL, no auth
$server = BetaManagedAgentsURLMCPServerParams::with(
    name: 'github',
    url: 'https://api.githubcopilot.com/mcp/',
);

// On each session: that customer's vault
$session = $client->beta->sessions->create(
    agent: $agent->id,
    environmentID: $environment->id,
    asyncTools: ['type' => 'enabled'],
    vaultIDs: [$vault->id],
);
```

A single agent then serves every customer. The `::with()` call as written needs PHP SDK 1.0.0 or later.